"Your export exceeds the import size limit" is a message from the import that copies conversations, projects, and files from Claude for Government Web (the web app) into Claude Desktop. It usually means you have more data than the import can bring over. Update Claude Desktop to version 4.29.0 or later, then run the import again. If the same message comes back after the update, contact your administrator, who can ask Anthropic for help.